Late on a Sunday, an engraver who sells custom pet tags on Etsy opens a new order and finds a note in French in the personalization field, followed by a longer message that might be a question or might be a complaint. He needs to understand both and answer in words the customer can read.

The Translate Listings for Etsy plugin, available in the Claude marketplace, includes a skill for this called `translate-buyer-messages`. It translates an Etsy buyer's message or order note, and it also writes a reply in the buyer's language, which here means French. The skill is intended for times when a seller gets a message, a question, personalization text or a complaint in another language. Both the engraving instructions and the longer message therefore fall within what it is described as handling.